An Amazon S3 bucket that holds Sealed Safety Data for Enterprise Frontier Safeguards (EFS, in beta) on Claude Platform is cleaned by Anthropic. Anthropic deletes an object from the bucket once everything in that object is past the retention period, which is up to 28 days after the request is sent. The customer doesn't set up any cleanup. One exception applies: old versions and some objects stay longer. Sealed Safety Data refers to prompts, responses, and model reasoning, encrypted in Anthropic's format.